**Q: Our small security team spends most of its week sorting incoming findings before anyone fixes a thing. Is there a part of that an AI model could take on?**

Anthropic addresses this in "Preparing your security program for AI-accelerated offense," where it calls triage a bottleneck because it requires expert review and classification. The article lists three jobs a frontier model can do to speed it up. It can deduplicate findings against an existing backlog. It can use its knowledge of your assets to estimate exposure. It can also draft remediation tickets in which the affected code paths are already identified. When the article suggests automation to cope with finding volume, it adds that humans should stay in the loop.